**What exactly triggers `LanguageModelError.contextSizeExceeded` with Claude? Need the precise conditions.**

Two conditions trigger it in Claude for Foundation Models, the beta Swift package for Apple's Foundation Models framework on OS 27. One is a request over the Claude API's size limit (HTTP 413). The other is an invalid request whose error message contains the word `context`.

The name can mislead: the usual error for a prompt that's too long does not map to `.contextSizeExceeded`. It reaches your app as one of the other API errors, whose type the package doesn't make public. To handle that case, keep a general `catch` after your `catch let error as LanguageModelError` clause and read `localizedDescription` for the API's error message.